**Q: First time setting this up. Where in GitHub do I put my Anthropic API key so the Claude Code Base Action can use it?**

Store it as a repository secret, a value that GitHub Actions workflows reference by name. The Claude Code Base Action README lists these steps:

1. Open the repository's Settings.
2. Go to "Secrets and variables" → "Actions".
3. Click "New repository secret".
4. Name it `ANTHROPIC_API_KEY`.
5. Paste the API key as the value.

The workflow then passes the secret to the action's `anthropic_api_key` input:

```yaml
anthropic_api_key: ${{ secrets.ANTHROPIC_API_KEY }}
```

This line goes under `with:` in the step that uses `anthropics/claude-code-base-action@beta`, and it keeps the key itself out of the committed workflow file.